A solo developer is building a recipe-planning app with a hand-written HTTP client. His plan is to store the meal planner's persona and tools on Claude Platform once, then point each new conversation at that stored definition. While drafting the request code, he wants to know whether he must opt in to anything first.

The stored definition is an agent configuration, part of Claude Managed Agents, and it is in beta on every model. A beta header is how a request gets access to an experimental feature before it joins the standard API. For agent configurations the required value is:

```
managed-agents-2026-04-01
```

He includes that beta header value on his requests for agent configurations, and it stays the same whichever supported model the planner runs on, `claude-sonnet-5-6` and `claude-haiku-5-5` included. With it in place, he creates the agent once and references its ID each time he starts a session.